**What big decisions do we actually have to make when rolling out Claude Enterprise?**

There are five of them. Structure & Identity covers your organizations and groups. Access determines which surfaces and connectors each group can use. Governance is about customization, Spend deals with caps and escalation, and Visibility concerns measurement and retention.

Claude Academy's course on deploying Claude Enterprise frames the rollout around these five and asks you to name an owner for each before you make any of them. The administrator who holds the Owner role takes part in all five, usually alongside other people such as identity, finance or risk staff.